A medical librarian has gathered trial records, two protocols and a regulatory review for a colleague's forecast, and he wants to know where each item lives once the run starts.

In Clinical Trial Forecast, a skill in Anthropic's anthropics/life-sciences repository that estimates a registered trial's chance of success, these are called the run's files. They are either attached to the task or packed into the skill's data/ folder. Registry records sit under raw/ctgov/. Documents, meaning papers, protocols and regulatory documents, sit under sources/docs/ and are listed in sources/INDEX.tsv.

Every step of the run may use these files. A run on files only uses nothing else, so in that case what the librarian collected is all the material the forecast has to draw on.